**Q: In `/math-proof:siege`, why does the judge mark the goal settled before the checkers have reported back?**

It is a matter of numbering. The siege skill in the math-proof plugin tells the judge to write the goal's settled status line (PROVED or REFUTED) in the very round whose result files first contain the complete written proof. The judge composes its verify queries, which have workers check that proof, in the same step. When their answers return, the ledger line they certify already has a number, and an `[AUDIT]` line has to cite the `[GOAL]` entry by that number. New lines are numbered on from the last entry of `DIR/ledger.md`, in file order. If a verify query finds a gap, the PROVED line is retracted and the goal returns to OPEN.